**The `--ax-screen-reader` flag**

`--ax-screen-reader` is a command-line flag for Claude Code. Running the `claude` command with it turns on screen reader mode, the opt-in mode in which Claude Code renders its interface as plain text for people who use a screen reader.

```
claude --ax-screen-reader
```

The flag is one of three ways to enable the mode; an environment variable and a setting are the other two.